Getting a status report out of an agent whose scripts are still open is more likely when the client asks for it directly in a message. The request helps because some of the agent's text can go missing in a Claude Managed Agents session with async tools, a beta feature. If the agent writes something and starts a script or a wait within one response, that text might never show up as an `agent.message` event. Asking raises the odds of a report without guaranteeing one.